**Paying for output you don't see on Claude Opus 5.6**

Output billing for a Claude Opus 5.6 request can include tokens whose text was never returned. These are thinking tokens: the Claude API charges them as output tokens, and they use up part of the request's `max_tokens` allowance. Budgets and limits need to account for them. To cut the number, reduce the effort level in the Messages API request, for example with `"output_config": {"effort": "low"}`.